Dependencies change in most languages when a project leaves Amazon Bedrock for Claude Platform on AWS. Python's `anthropic[bedrock]` gives way to `anthropic[aws]`, TypeScript's `@anthropic-ai/bedrock-sdk` to `@anthropic-ai/aws-sdk`, C#'s `Anthropic.Bedrock` to `Anthropic.Aws`, Java's `com.anthropic:anthropic-java-bedrock` to `com.anthropic:anthropic-java-aws`, and Rust's `anthropic --features bedrock` to `anthropic --features aws`. Go moves to `github.com/anthropics/anthropic-sdk-go/v2/aws`. PHP stays on `anthropic-ai/sdk` and Ruby on `anthropic`. The client changes too: in place of `AnthropicBedrockMantle`, `AnthropicBedrock`, or the Bedrock SDK, you use a platform-specific beta client, called `AnthropicAWS` in Python.